**`inline_agents`: one switch per setting, one list per switch**

`inline_agents` controls whether unsaved, on-the-spot agents are allowed in Claude Managed Agents (beta). It appears once under `subagents` and once under `workflows` in the `multiagent` block, and both copies start enabled. Assign `{"type": "disabled"}` to turn either off. Wherever it is off, that setting's own `predefined_agents` list needs one entry or more. Those lists begin empty, and leaving one so produces a 400 error. For updates, the server validates the settings that result from the update. The `multiagent_20261001` type is unavailable on Amazon Bedrock.